**Progress bar overflowed: context `percentage` came back above 100. Bad data?**

The value is valid. In `SDKContextUsage`, the TypeScript Agent SDK's structured `/context` report, `total_tokens` is Claude Code's estimate of the tokens in use, and it isn't clamped to the window. When a session is over the limit, `total_tokens` can be larger than `raw_max_tokens`, the window it is measured against. Since `percentage` is `total_tokens` expressed as a rounded percentage of `raw_max_tokens`, it can pass 100 too. Cap the bar width in your own code:

```typescript
// usage is an SDKContextUsage
const barWidth = Math.min(usage.percentage, 100);
```